A grants officer's new computer has arrived, and she wants to pack up her Claude Desktop (Claude for Government) chats and projects from the old one. Her organization allows export and import between computers, so she creates a zip file.

1. On the old computer, open the account menu, select **Settings**, and open the **Import & export** page.
2. Select **Export**, then **Export** again in the dialog.
3. Choose where to save the zip file.
4. Read the last screen, which lists anything the export skipped.

The zip file is not encrypted, and anyone who has it can read it. Keep it private, copy it to the new computer only in a way your organization allows, and delete every copy when you no longer need it. Both computers need Claude Desktop 6.6395.0 or later.